# The parts of a Managed Agents deployment

Claude Managed Agents, in beta on the Claude API, distinguishes an agent from a deployment of that agent. The deployment is the configured instance. It joins the agent with an environment, with credentials, with initial events and with a schedule, which together let the agent run autonomously. Of these four, the schedule is the optional one.

The API represents a deployment as a `BetaManagedAgentsDeployment` object, which is what the Archive Deployment endpoint returns. A sample object for a deployment named "Daily order report" has eighteen fields, which can be grouped for study:

- Identity: `id`, `name`, `description`, `metadata`, and `type`, whose value is `"deployment"`.
- Configuration: `agent`, `environment_id`, `vault_ids`, `resources`, `initial_events`, `schedule`, `async_tools`, `budget`.
- State and time: `status`, `paused_reason`, `created_at`, `updated_at`, `archived_at`.

The `initial_events` array can carry a user message. In the order-report deployment it holds the instruction for the agent:

```json
{
  "type": "user.message",
  "content": [
    { "type": "text", "text": "Compile yesterday's orders into report.md." }
  ]
}
```

Timing comes from `schedule`, which can be a cron schedule made of an expression and a timezone:

```json
{
  "type": "cron",
  "expression": "0 9 * * 1-5",
  "timezone": "America/Los_Angeles"
}
```

That expression covers weekday mornings in the Los Angeles timezone. When the API returns the schedule, it also includes `last_run_at`, a single timestamp, and `upcoming_runs_at`, an array of timestamps.